**Can I give a Claude Managed Agents agent the standard toolset but switch off web access tools, without listing every other tool?**

Yes. The `agent_toolset_20260401` entry has `default_config` for toolset-wide defaults and `configs` for individual tools by name. Enable the toolset by default, then disable `web_fetch` and `web_search`. In the Python SDK (beta):

```python
agent = client.beta.agents.create(
    name="Coding Assistant",
    model="claude-opus-5-6",
    tools=[
        {
            "type": "agent_toolset_20260401",
            "default_config": {"enabled": True, "permission_policy": {"type": "auto"}},
            "configs": [
                {"name": "web_fetch", "enabled": False},
                {"name": "web_search", "enabled": False},
            ],
        },
    ],
)
```

Set either web tool's `enabled` to `True` only when the job needs the web. Under the `auto` permission policy, a tool call can pause for your approval, so your event loop has to answer it. If nobody is watching the run, answer `deny`.